An operations lead at a property-management company keeps a spreadsheet that matches each agent run to a building and a maintenance ticket. It falls out of date whenever someone forgets a row.

Managed Agents in the Claude API (beta) lets those labels live on the session itself. In `POST /v1/sessions`, the optional `metadata` parameter attaches arbitrary key-value pairs with string values, and the optional `title` gives the session a human-readable name.

```json
{
  "agent": "AGENT_ID",
  "environment_id": "ENVIRONMENT_ID",
  "title": "Boiler fault, Elm Court",
  "metadata": {
    "building": "elm-court",
    "ticket": "4821"
  }
}
```

The limits are firm: `metadata` allows at most 16 pairs, with keys up to 64 characters and values up to 512 characters, and `title` is capped at 500 characters. The ticket number is written as `"4821"` in quotes because metadata values are strings.